# Review Notes on a Draft MCP Charter Pull Request

A contributor has drafted a charter for a hypothetical Model Context Protocol (MCP) working group and asked a colleague to check the branch of `modelcontextprotocol/modelcontextprotocol`. A charter is the MDX document that describes a group. The branch changes one file:

```text
added: docs/community/working-groups/example.mdx
```

**1. Sponsorship is not mentioned.** Please confirm that the group is sponsored under "Forming a group". Sponsorship has to be in place before the charter is submitted.

**2. Two additions are missing.** A charter pull request adds three things, and this branch has only the charter file. It still needs a navigation entry in `docs/docs.json`, under Working Groups in this case (an interest group would go under Interest Groups), and a line under "Current groups".

**3. An HTML comment will break the build.** The draft contains this line:

```mdx
<!-- TODO: tighten the scope wording -->
```

MDX builds fail on HTML comments, so remove it. For the template's own `{/* */}` guidance comments, either delete them or keep them untouched. Avoid rewrapping one over several lines, since `npm run format` corrupts a `{/* */}` comment that spans lines.

**4. Shared rules are copied into the charter.** Several paragraphs repeat text from "Working Groups and Interest Groups". Cut them. Those rules already bind every group, and the charter is limited to this group's mission, scope, leadership, membership and operations.